An IT help-desk bot on the Claude Messages API has an "escalate" button. Pressing it partway through a chat raises the request's top-level effort so that Claude works harder on the problem. The developer notices that the turn right after the click costs far more in input than the turns before it.

The top-level effort setting shapes the rendered prompt on the Messages API. Changing it mid-conversation can therefore invalidate all or part of the prompt cache, and text that was being read from cache can be billed again. The developer can confirm this by comparing `cache_read_input_tokens` before and after the click. Two fixes fit: hold the top-level effort steady for the whole conversation, or use the per-message form of effort, which keeps the cache on the models and `thinking` settings that accept it.